**Questions and answers on what Outtake learned from the Recon Agent**

*What is the Recon Agent, and is it in use?*
It is a long-running autonomous cyber investigator that Outtake, an AI cybersecurity company, built on Claude. It was live and running investigations when Anthropic wrote about it on July 22, 2026.

*When a long-running agent misses an instruction, why not add a line to the system prompt?*
Jack Hayford, engineering lead for Outtake's agent platform, said that doing so is the natural response and may work initially. But for long-running agents that grow complicated over time, "prompts are suggestions." A line such as "when X happens, make sure you do Y" is at risk because, as the agent runs longer, every single word in the prompt will probably be ignored eventually.

*Which step of agent development costs the most?*
According to Hayford, evaluating the output is the most expensive step in the loop of modern agent development. Outtake began by manually reviewing the agent's performance after each run, and found that reading a 30-minute transcript was brutal and did not scale.

*Are evals mainly about reliability?*
That is the conventional view, in which evals, meaning graded and repeatable checks of a run, act as a quality gate. Outtake's takeaway is that speed is the bigger payoff for long-running agents. Manual "reflections" on runs should be the roadmap to automated evals that tighten development cycles.

*What happens when the agent reaches out to the internet?*
As of July 22, 2026, Outtake was scoring trust at exactly that point. It was implementing a checkpoint that evaluates what the agent is about to touch, asking whether the page is an impersonation, whether it is malware, and whether it is trying to prompt-inject the agent, meaning hijack it through the page's content.